Returning Claude's earlier thinking blocks, the response blocks that carry its reasoning, does not by itself guarantee that Claude can use them. If an application has altered previous messages, its tools or its system prompt, blocks that come later in the conversation may no longer be valid. A set of checks settles whether the returned blocks are usable, and Claude Platform calls these checks preserved thinking.